**Where does the environment ID come from?**

*New here. I created an agent on our self-hosted Claude Managed Agents server. What else do I need to start a session?*

A session takes two IDs: the agent's, which looks like `agent_011CYm1BLqPXpQRk5khsSXrs`, and an environment's, which looks like `env_01595EKxaaTTGwwY3kyXdtbs`. The environment is what a worker serves when it runs the agent's built-in tools.

Your deployment may already have one. The quickstart stack makes an environment called `compose-sandbox`, and the Helm charts make one called `default`. To see the name and ID of each environment, run:

```bash
ant beta:environments list
```

If you run workers of your own, use the environment ID that the admin CLI printed when you set them up.